**How do I get rid of the `workspace/*` wildcard in my Claude Platform on AWS key policy and name workspaces one by one?**

Replace the `aws:SourceArn` value with a JSON array of full workspace ARNs, in both service principal statements (`AllowClaudePlatformOnAWSCrypto` and `AllowClaudePlatformOnAWSDescribe`):

```json
"ArnLike": {
  "aws:SourceArn": [
    "arn:aws:aws-external-anthropic:<REGION>:<AWS_ACCOUNT_ID>:workspace/<WORKSPACE_ID>"
  ]
}
```

This is the tightest scope for a customer-managed encryption key (CMEK): only the listed workspaces can make any call, `kms:DescribeKey` included. The `StringEquals` entry for compartment IDs becomes optional. `<WORKSPACE_ID>` takes the workspace ID that begins with `wrkspc_`, not the compartment ID, and the array must include every workspace the key is already attached to.